The Filevine API Connector for Claude lists tools named for documents, folders and notes. Four concern documents: `get_fv_app_DocumentSearch`, `get_fv_app_DocumentSeries`, `get_fv_app_Documents` and `get_fv_app_Documents_2`. Another four concern folders: `get_fv_app_Folders`, `get_fv_app_Folders_2`, `get_fv_app_Folders_children` and `get_fv_app_Folders_list`. The notes tool shown on the Claude marketplace page is `get_fv_app_Notes`. Every one of these nine names begins with the prefix `get_fv_app_`.